LLM-based classification, as described in the Claude Cookbook guide "Classification with Claude" (May 19, 2024), uses a large language model to assign categories to text. One advantage that the guide names is that the model can provide natural language explanations and justifications for its decisions. Those explanations make the classification process more interpretable and more transparent. The guide lists explainable results among the things a reader learns to design for, and its Python insurance support ticket classifier runs on `claude-haiku-5-5`.